**Does a session inherit effort when it swaps models?**

No. In Claude Managed Agents, a session that is started with its own model settings ignores the effort level saved on its agent. If those settings name no level, the session runs at the chosen model's default effort. This matters when trying out another model for a single session: the comparison may differ in effort as well as in model. The cause is the per-session `model` override, which replaces the agent's entire `model` object, including its `effort` field.